# Code review: an External Storage lookup for Claude Platform on AWS

The script under review should fetch one External Storage (a bucket in the organization's own cloud account that receives inference data) through Claude Platform on AWS, using the beta Get External Storage endpoint.

**Submitted version**

```bash
curl https://aws-external-anthropic.$AWS_REGION.api.aws/v1/organizations/external_storage/$EXTERNAL_STORAGE_ID \
    -H 'anthropic-version: 2026-10-21' \
    -H 'anthropic-beta: efs-2026-10-01' \
    -H "Authorization: Bearer $ANTHROPIC_API_KEY"
```

**Comment 1: authentication.** The host is right, but the bearer header comes from the `api.anthropic.com` form of the request. On Claude Platform on AWS the request is signed with AWS SigV4, carries the session token in `x-amz-security-token`, and names the workspace in `anthropic-workspace-id`.

**Revised version**

```bash
curl https://aws-external-anthropic.$AWS_REGION.api.aws/v1/organizations/external_storage/$EXTERNAL_STORAGE_ID \
    -H 'anthropic-version: 2026-10-21' \
    -H 'anthropic-beta: efs-2026-10-01' \
    --aws-sigv4 "aws:amz:$AWS_REGION:aws-external-anthropic" \
    --user "$AWS_ACCESS_KEY_ID:$AWS_SECRET_ACCESS_KEY" \
    -H "x-amz-security-token: $AWS_SESSION_TOKEN" \
    -H "anthropic-workspace-id: $ANTHROPIC_AWS_WORKSPACE_ID"
```

**Comment 2: the ID.** On this platform, storage with `provider_config.type` equal to `aws` is identified by its bucket ARN, so `EXTERNAL_STORAGE_ID` should hold that ARN and not an `estrg_` value.

**Comment 3: parsing the bucket details.** Code that consumes the output should look under `provider_config`, where the bucket details are nested. Anthropic's example response for an AWS bucket shows this shape:

```json
{"account_id": "111122223333", "bucket_name": "acme-safety-retention", "region": "us-east-1", "type": "aws"}
```

**Comment 4: error handling.** The script ignores failures. Get External Storage can answer with HTTP 400 and the code `invalid_storage_arn`, which is reported in `error.details.error_code` of the response body. Please read that field, and handle the Claude API's general HTTP errors too, since any method can return them.